**Subagent threads are persistent**

A subagent's thread in Claude Managed Agents (beta) is the context-isolated event stream where a delegated agent works, and it is persistent. The delegating agent can send a follow-up to a subagent that it called earlier, and that subagent retains everything from its previous turns. The thread stays available until you archive it. Threads of a workflow run differ: the agent can't send them follow-up messages.